What return should shareholders be assumed to require? A buy-side analyst needs that figure for a discount rate and wants defensible inputs.

Task 3 (Valuation Analysis) of the initiating-coverage skill, in Anthropic's anthropics/financial-services repository, uses the capital asset pricing model (CAPM):

```
Cost of Equity = Risk-Free Rate + Beta × Equity Risk Premium
```

The risk-free rate is the 10-year Treasury yield, and the current rate has to be checked; the skill gives 4.0-4.5% as of late 2024 only as an example. Beta is the company's beta from Bloomberg/FactSet or a peer average. The equity risk premium is 5-6%, the historical average.

The skill's illustration is `Cost of Equity = 4.2% + 1.3 × 5.5% = 11.35%`. The analyst would substitute today's Treasury yield and her company's own beta. The result feeds into the weighted average cost of capital (WACC).